Priya has just joined a team that builds scheduling software, and her first assignment is to add Zoom calls to the product. She would rather learn the usual traps now than discover each one in production.

A list of those traps exists in the Zoom plugin, a partner-built Claude plugin in Anthropic's knowledge-work-plugins repository on GitHub. Its general skill carries a reference titled "Known Limitations & Quirks," described as "Common gotchas and limitations developers encounter." It covers recordings, API behavior, the Video SDK on the web, SDK signatures, SDK downloads, and notes for iOS, Android and Linux.

Priya can open it at this path in the repository:

```
partner-built/zoom-plugin/skills/general/references/known-limitations.md
```

It also points to Zoom's developer forum at https://devforum.zoom.us/, for searching known issues, and to support at https://devsupport.zoom.us/.